**Deleting versus archiving a Bedrock session in Go**

A session in the beta Bedrock namespace of anthropic-sdk-go can be either archived or deleted, and the two operations answer with different types. Archiving posts to /v1/sessions/{session_id}/archive and yields the session type, `*anthropic.BetaManagedAgentsBedrockSession`. Deleting sends DELETE to /v1/sessions/{session_id} and yields `*anthropic.BetaManagedAgentsDeletedSession`. On `client.Beta.Bedrock.Sessions`, these are the methods `Archive` and `Delete`.

```go
var archiveBody anthropic.BetaBedrockSessionArchiveParams
archived, err := client.Beta.Bedrock.Sessions.Archive(ctx, sessionID, archiveBody)

var deleteBody anthropic.BetaBedrockSessionDeleteParams
deleted, err := client.Beta.Bedrock.Sessions.Delete(ctx, sessionID, deleteBody)
```